**Is there a separate timeout variable for PowerShell in Claude Code?**

*Claude uses the PowerShell tool on my machine. The `BASH_` timeout variables obviously don't apply, so what are the PowerShell equivalents called?*

Despite their names, they do apply. Claude Code's PowerShell tool follows the Bash tool's foreground timeout rules and reads the same pair of environment variables, in milliseconds. `BASH_DEFAULT_TIMEOUT_MS` is the timeout when Claude passes none, two minutes by default. `BASH_MAX_TIMEOUT_MS` is the ceiling on what Claude requests, ten minutes by default, unless `BASH_DEFAULT_TIMEOUT_MS` is larger and becomes the ceiling. Background commands in unattended sessions, such as `-p` runs or CI jobs, are subject to a separate time limit.